**Pinning an STS client's region for `GetWebIdentityToken`**

`region_name` is the `boto3` argument that pins a Python STS client to a region, as in:

```python
sts = boto3.client("sts", region_name="us-east-1")
```

It matters for Claude API Workload Identity Federation because AWS offers `GetWebIdentityToken` only on regional STS endpoints. When a client in any language reports that the operation does not exist, pin it to a region such as `us-east-1`. Then confirm that the installed AWS SDK version includes the API.